Which lines actually change? A bike-share operator is keeping its deployment files while replacing a breached link between Claude and its fleet-status server, and the engineer wants the exact list.

For a replacement MCP tunnel in Claude Enterprise, the list depends on how the tunnel stack is installed.

* **Helm:** change `tunnel.id` and `tunnel.domain`, and set `tunnel.connectTokenSecret` to the Secret of the new connect token. With Argo CD, these changes are made in the Application.
* **Docker Compose:** change `TUNNEL_ID` and `TUNNEL_DOMAIN` in `.env`.

The engineer makes these edits after an Owner creates the new tunnel and before installing. Reusing files is ruled out if the old tunnel's banner said "This is a beta tunnel"; that case needs a new `values.yaml` on Helm or a new directory on Docker Compose.